A 400 response comes back when a spend limit's target does not match the kind of Anthropic organization setting it. Per-member (`user`) limits are for Claude Enterprise organizations, whereas `organization` and `workspace` limits are for Claude Console organizations. Those last two can be set through the API only as part of an early access preview, which is requested through the Anthropic account team. In the Anthropic Terraform provider, the target is chosen with the `scope` attribute of `anthropic_beta_spend_limit`.